**Already subscribed to Claude on a phone? Wait before claiming a gift**

A person with an active iOS or Android subscription to Claude cannot claim a gifted plan immediately; the mobile subscription has to end first. After it has ended, the recipient goes to the web to activate the gift. The address for redeeming a Claude gift subscription is claude.ai/gift/redeem.